**Comparison: three Claude Enterprise features that use Microsoft Purview sensitivity labels**

Companies already classify files and email with Microsoft Purview sensitivity labels (MIP). On December 9, 2026, Anthropic announced that Claude Enterprise supports these labels, so that the classification can apply to how employees use Claude. The three features differ in where they work and what they produce.

| | Label blocking | Inference hook file checks | Label IDs in the Compliance API |
|---|---|---|---|
| Where | Microsoft 365 connector; Claude for Excel, PowerPoint, Word, and Outlook | Files attached in a chat or project, including chats in the unified Claude experience | Upload events in the Activity Feed, for Word, Excel, PowerPoint, and PDF files |
| Result | Claude won't act on files and email with blocked labels | A file is allowed or denied by its label or content | The event can include IDs of labels read from the file |
| Stated limit | Depends on the labels Microsoft reports; doesn't cover all files or surfaces | Don't cover every file or Claude surface | Not every label or upload is covered |
| Status on December 9, 2026 | Generally available | Beta | Beta |

Control over the two features that stop content sits in different places. For blocking, Owners connect their Microsoft Entra tenant in Organization settings and pick labels. For file checks, the organization sets rules in its own data security tools, which inference hooks connect to Claude.

What happens at the moment of refusal also differs. A blocked file or email opened through the Microsoft 365 connector gives Claude a notice in place of the content, while people in the Office add-ins see a message that Claude is unavailable for that document or email. A file denied by a file check isn't stored or passed to Claude.